**Q: What fields go in an `mcp_servers` entry for the Claude Office add-ins? Which are mandatory?**

Only `url` is required. For the Excel, PowerPoint, Word, and Outlook add-ins on a third-party platform, each entry describes one remote MCP server:

- `url` (required): the server's MCP endpoint as an `https` URL. The add-in sends every MCP request to it as a `POST`.
- `label` (optional): the name in the "Connectors" menu. It defaults to the URL's host and path.
- `headers` (optional): header names and values sent with every MCP request, such as a static API key.
- `discover` (optional): whether users sign in to the server with OAuth.

```json
{
  "url": "https://tools.example.com/mcp",
  "label": "Internal tools",
  "headers": { "X-Api-Key": "sk-tools-xxxxx" }
}
```